**`build_graph_pipeline`**

`build_graph_pipeline` is the Python graph traversal builder in the Claude Cookbook's MongoDB Atlas recipe for Claude Managed Agents. It first matches transactions whose `sender.account_number` equals the given account, then runs `$graphLookup` from recipients to later senders, storing the result in `chain` with a `depth` field. `max_depth` defaults to 4 and `collection` to "transactions".

```python
def build_graph_pipeline(
    account_id: str, *, max_depth: int = 4, collection: str = "transactions"
) -> list[dict]:
    return [
        {"$match": {"sender.account_number": account_id}},
        {
            "$graphLookup": {
                "from": collection,
                "startWith": "$recipient.account_number",
                "connectFromField": "recipient.account_number",
                "connectToField": "sender.account_number",
                "as": "chain",
                "maxDepth": max_depth,
                "depthField": "depth",
            }
        },
    ]
```